**Q: I'm new to the commercial-legal plugin. When it "orients" on a vendor contract, what does it write down?**

Step 1 (Orient) of the plugin's `vendor-agreement-review` skill tells Claude to read the whole agreement once, fast, and fill in a table:

- Agreement type: MSA (master services agreement), SaaS subscription, professional services, license or other.
- The company's side: the plugin assumes customer and flags it if not.
- The counterparty's name, and whether it is a BigCo (won't negotiate) or a startup (will).
- Annual or total contract value, if stated.
- Term length and renewal mechanics.
- Whether a DPA (data processing agreement) is attached, referenced by URL or missing.
- Whether the order form is a separate document or integrated.